Uploading or pushing work as it goes is the habit an agent needs during a long turn in self-hosted Claude Managed Agents on Kubernetes or Docker Compose. Sandboxes there stop after about 1 hour, and only some of the work reaches the new sandbox: `/workspace` files are kept, while `/tmp` files and unsaved memory store changes are lost. Have the agent upload files or run `git push` at intervals through the turn.